Each form submission on a moving company's estimate page logs a brand-new `$agent->id`. The developer had assumed that the Claude assistant's definition vanished when the PHP request ended, so the handler rebuilt it every time.

Agents in Claude Managed Agents are persistent. An agent, the stored configuration of `model`, `system` and `tools`, is created once and afterwards referenced by ID, so `$client->beta->agents->create` does not belong in the request path. With the Anthropic PHP SDK, the fix is to run that call during setup, save the returned ID, and let the handler do only this:

```php
$session = $client->beta->sessions->create(
    agent: $storedAgentId,
    environmentID: $storedEnvironmentId,
);
```

The two variables hold IDs saved at setup time. The recommended route for that setup is to define the agent and environment as version-controlled files and sync them with the CLI command `ant apply`.